**Worked example: a report analyst on Claude Opus 5.6 with the Anthropic Python SDK**

A developer wants Claude to study a long annual report, over 20k tokens, and recommend focus areas. The call to the Claude API combines a role, a tagged document, and a closing query.

```python
client = anthropic.Anthropic()

prompt = """<documents>
  <document index="1">
    <source>annual_report_2023.pdf</source>
    <document_content>
      {{ANNUAL_REPORT}}
    </document_content>
  </document>
</documents>

Quote the relevant parts of the annual report in <quotes> tags first. Then identify strategic advantages and recommend Q3 focus areas."""

message = client.messages.create(
    model="claude-opus-5-6",
    max_tokens=1024,
    system="You are a business analyst who advises on strategy.",
    messages=[{"role": "user", "content": prompt}],
)

print(message.content)
```

Before sending, the developer replaces `{{ANNUAL_REPORT}}` with the report's text.

The first decision is the role. It is passed as the `system` argument, apart from the `messages` list, and it directs Claude's behavior and tone toward strategy work. One sentence suffices to have an effect.

The second decision is the order within the user message. The report opens the message and the request closes it. For inputs of this size, long material placed above the query performs better on all Claude models.

The third is markup. The file name goes in `<source>` and the body in `<document_content>`, both within a `<document>` tag. Adding a competitor analysis later means adding `<document index="2">` with the same subtags inside `<documents>`.

The last is the request for quotations ahead of the analysis, which helps Claude attend to the pertinent passages. The response comes back in `message.content`.